Vuetify MCP covers Vuetify0, the headless composable/component surface of the Vuetify ecosystem, with these tools:

```
get_vuetify0_component_guide
get_vuetify0_component_list
get_vuetify0_composable_guide
get_vuetify0_composable_list
get_vuetify0_exports_list
```

Components and composables each have a guide tool and a list tool, and exports have a list tool. Vuetify MCP is the official hosted Model Context Protocol server for Vuetify, listed on the Claude marketplace.